How long can a museum audio-guide company leave its caption writer untouched? Priya is drafting next year's maintenance plan and keeps a wall calendar of guessed switch-off dates for the Claude models behind her products, collected from hallway conversations.

The "Model deprecations" page on Claude Platform replaces that calendar. At https://platform.claude.com/docs/en/about-claude/model-deprecations she finds the lifecycle status and the retirement commitments for every Claude model, so a single page covers whichever models her products call.

Her caption writer uses Claude Sonnet 5.5 (`claude-sonnet-5-5`), released September 28, 2026. Its status is Active (legacy): it remains available, and its retirement is set for not sooner than September 28, 2027. That wording gives the earliest possible date, not a scheduled shutdown day, so Priya records it that way. Anthropic suggests considering a migration to Claude Sonnet 5.6, the current Sonnet model, which she adds to the plan.